A missing or expired GitHub connection on your Claude account makes Claude Code refuse an ultrareview of a pull request, since the cloud clone uses that connected account. After you connect one, allow a minute and then repeat the command, for example `/code-review ultra 1234`. You can connect in the browser at https://claude.ai/connect-github, which is the only option the message lists when the session lacks the command-based route. That route, which reuses your GitHub CLI login, is `/web-setup`.